While drafting a contingency plan, the lead of a genealogy-research service asks whether customers' long-lived agent sessions would have to be rebuilt if a beta tool option were withdrawn. She has pencilled in a migration job that recreates them all.

The sessions run on Claude Managed Agents (beta, header `managed-agents-2026-04-01`) and were created with async tools through the `async_tools` field. The migration job isn't needed for this case: if Anthropic stops offering async tools for new sessions, sessions that already exist keep them.

The plan should cover session creation instead. A new request that sets `async_tools` would then fail with status 400, the error code `async_tools_unsupported` and a message containing `is not available for this session`. The service can handle that by omitting `async_tools` from new sessions, or the team can contact support.